**A notice in one workspace, silence in another**

Two admins compare notes after testing their assistants in Slack. Priya, at a logistics firm, got a notice beginning "Claude isn't on in this channel yet". Marco, at a language school, got nothing back at all.

Both are testing Claude Tag, the Team and Enterprise plan product that puts Claude in Slack channels, and the two symptoms have different causes.

Priya's notice means the final setup step, Launch Claude Tag, hasn't been finished. An Owner of her Claude organization returns to `claude.ai/admin-settings/claude-tag` and completes it by clicking **Launch Claude Tag**.

Marco's silence means the channel isn't covered. He goes to `claude.ai/admin-settings/claude-tag`, opens the **Channels** tab under **Claude's access**, and checks that his Slack workspace appears there.